**Q: I'm assuming every step of the single agent loop kit, merging included, was tried on a real model. Safe assumption?**

It is not. The README of the single agent loop kit (GitHub repository anthropics/single-agent-loop-kit) records two real-model runs of its support-desk example and lists what was not run on a real model: the merge and upkeep steps, the finished `single_loop/` version of the example, tasks t18 and t19, starting from a repo with no eval, and the kit on any system other than the example. There is one further caveat. The skill's wording changed after the second real run, and the README says that no session had yet followed the reworded steps.